**Where the Zeeg plugin for Claude connects**

*Question: I assumed the Zeeg plugin talks to a server in the US. Which endpoint does it use?*

The server isn't in the US. The Zeeg plugin for Claude connects to the Zeeg MCP server, which the plugin's marketplace listing says is hosted in Germany. The address that the plugin's Zeeg connector connects to is `api.zeeg.me`. The plugin's three skills (agent-tuning, booking-operations and crm-hygiene) each do their work through the Zeeg MCP tools, whether the job is reviewing an AI phone agent's calls, moving a meeting or finding duplicate CRM records. In short, the endpoint is `api.zeeg.me` and the hosting country is Germany.